**Is there any way to get Claude to work inside Microsoft Word on my Mac? I'd like it to draft and edit documents in Word itself.**

Yes. The Claude plugin marketplace lists an extension called Word (By Anthropic), which lets Claude interact with Microsoft Word on macOS. With it, Claude can create documents, edit them, apply formatting and manage the files. The listing sums up its purpose as "Control Microsoft Word with AppleScript automation," and you install it with the listing's "Add to Claude" option. The extension is described for macOS specifically, so the Mac version of Word is the one it works with.